A reporting specialist at an engineering firm pulls February's integration usage, ending her range on February 28, and finds the last day of the month missing.

The cause is `ending_date` on the Claude API's Get Connector Usage endpoint. This optional UTC date, in YYYY-MM-DD format, is the exclusive end of the range, so covering all of February means ending on March 1:

```
GET /v1/organizations/analytics/connectors?starting_date=2026-02-01&ending_date=2026-03-01
```

`ending_date` is only valid together with `starting_date`. It can be at most today and at most 366 days after `starting_date`. When omitted, it defaults to today, resolved once when the first page is served and reused for the rest of the pagination sequence, so a long export that crosses midnight keeps the same range. The endpoint is available on a Claude Enterprise plan with an API key that has the `read:analytics` scope.